Customers stuck on a flat-pack wardrobe snap a phone photo and ask a furniture maker's Claude API helper where the leftover dowel goes. The handler attaches the photo exactly as uploaded and pastes in the assembly guide for the entire product range. Input tokens dwarf everything else in the logs.

Both habits match what a code-based cost estimate looks for. The first check concerns reference material: is documentation or a manual inlined into every request? Here the full guide travels with each question, whichever product it concerns. The second concerns media: are images, PDFs or large files entering the context at full size? The untouched photos qualify.

A usage report would show the large input total but not these causes, which appear in the request-building code. The developer records both and sizes each as a lever before editing anything.